The Step 5 checklist in the hiring-review skill of Anthropic's employment-legal plugin (anthropics/claude-for-legal) sets out what Claude checks in the offer letter itself. At-will language should be present and not undermined elsewhere, for US hires only. Contingencies should be clear: background check, reference, and I-9 if US or right-to-work verification for the applicable jurisdiction. Start date, title, salary and reporting structure should be stated. Any equity terms should be consistent with the plan, and an integration clause should make the letter the whole deal.